**The `--beta` flag in `ant` CLI 2.0.0**

`--beta` passes a beta header on a command of Anthropic's `ant` CLI. In version 2.0.0, the first to use Claude API version `2026-10-21`, the `ant models` commands stop accepting this flag. It remains available for model commands under `ant beta:models`, so only the command group changes:

```bash
# Before
ant models list --beta "$BETA"

# After
ant beta:models list --beta "$BETA"
```